Three different endings can leave a parser with bad input even when the Claude API request used structured outputs to enforce a JSON schema. Claude may decline for safety reasons and produce something off-schema, reported as `"refusal"`. The token limit may cut the JSON off, reported as `"max_tokens"` and addressed by a higher limit. On Claude Opus 5.6 and Claude Sonnet 5.6, the output may never conform at all, reported as `"schema_enforcement_failed"`. All three appear in `stop_reason`, which code should read before any parsing starts.